**`--rename` in the MCP Inspector CLI**

`--rename` accompanies `--method servers/edit` in the MCP Inspector CLI and gives a catalog entry a new name. The catalog is the Inspector's file of named servers. `--server` identifies the entry by its current name, and `--rename` carries the new one. The CLI refuses a `--rename` when the secret store is in-memory, because the secrets would be lost when the run exits.

```bash
mcp-inspector --cli --method servers/edit --server my-server --rename my-renamed-server
```